An integration test for a wedding-planning assistant refuses to go red. It rewrites an early message about the guest count, swaps the model from `claude-fable-5-1` down to `claude-opus-5`, replays the stored `thinking` blocks (the reasoning from earlier turns) and expects a failure. The Claude API answers 200.

The test's expectation is wrong. As of 2026-09-03, a request that combines a downgrade with an edit to the history returns 200 in both modes of `prefix_mismatch_behavior`, the setting for edited history: `"error"` and `"drop_block"`. Claude Opus 5 cannot read Claude Fable 5.1's blocks, so the API drops them from that request and does not bill the dropped tokens.

The developer should assert a 200 for this case under either mode. A test meant to show `"error"` reacting to an edit should leave the downgrade out and change only the history.